Developers who want comprehensive optimization of a project can begin with one npm command, which installs the agentic terminal coding tool Claude Code:

```
npm install -g @anthropic-ai/claude-code
```

Those who want an immediate analysis instead can paste slow functions into the Claude.ai web interface, which returns complexity analysis along with optimization recommendations. These are the two starting points that Anthropic set out on October 6, 2025 in its article "Optimize code performance quickly."